# Design note: relinking versus unlinking in Claude's Personal Finance

Personal Finance, a beta on Pro, Max, and Ultra plans in the US, connects Claude to banks through Plaid. Linking a bank again and unlinking it serve different purposes.

**Unlinking works on a whole login.** Selecting "Unlink" on a bank and then "Unlink" again to confirm (on iOS and Android, tap the bank first) stops Claude from reading that bank. Every account linked with that login is dropped, since no option exists to unlink one account. Unlinking doesn't erase the past: Claude's earlier answers stay in chats, artifacts, and shared links until you remove them. The bank can be linked again later.

**The last unlink is destructive.** When no other bank remains, the dashboard resets. Widgets, widget settings such as budgets, and setup answers are deleted with no way to undo it.

**Adding an account means relinking.** The messages "Nothing new was linked." and "[Bank] is already linked." say that Claude found no new account. Link the bank again, and in Plaid share the full set: the new account plus all the others Claude should read.

**Repair also starts with relinking.** For "Claude can't read this bank," the order is to link first and unlink second. Use "Link another account," and if Claude asks, choose "Switch to the new link" so that the new sign-in replaces the old one, or "Keep both" when switching isn't offered. Unlink the old entry afterward if it's still listed. The sole exception is at the 16-bank limit, where you unlink the broken bank before linking it again.